The Registry WG owns the registry schema of the Model Context Protocol (MCP). For that reason, registry schema decisions are out of scope for the Skills Over MCP Working Group, which defines how agent skills are discovered, distributed, and consumed through MCP. The skills group contributes requirements and coordinates on schema changes, but it does not own the schema.